**Q: I come from antibody engineering. I assume the developability flags I know won't carry over to a de novo miniprotein?**

Your assumption holds. Antibody flag sets are calibrated on clinical IgGs and do not transfer to other folds, so the thresholds reference of Anthropic's binder-gauntlet skill lists them for orientation only. One is Jain et al. (PNAS 2017), covering 137 clinical-stage monoclonal antibodies across 12 biophysical assays, where approved antibodies carried the fewest flags. The other is the Therapeutic Antibody Profiler (Raybould et al., PNAS 2019), based on 242 clinical-stage Fvs. Its five guidelines cover total CDR length, CDR-vicinity surface-hydrophobicity patches, positive-charge patches, negative-charge patches and Fv charge symmetry.